An organizer of online town-hall sessions has asked her developer to find out, right after someone enters the meeting, who that person is within the call and who else is attending. The site uses Client View, the full-page mode of the Zoom Meeting SDK for Web. In the Zoom plugin's example (the web reference in Anthropic's knowledge-work-plugins repository), both lookups happen in the `success` callback passed to `ZoomMtg.join()`:

```javascript
success: (res) => {
  console.log('Joined meeting');
  ZoomMtg.getAttendeeslist({});
  ZoomMtg.getCurrentUser({
    success: (res) => console.log('Current user:', res.result.currentUser)
  });
},
```

`getAttendeeslist` is written with a lowercase "l" in "list" and is called with an empty object. `getCurrentUser` takes its own `success` callback, and the current user is found at `res.result.currentUser`. Placing them there means they run once the join has succeeded.